**Q: One of our people has an active account in Claude for Government but can't use Claude. Doesn't being an active member cover it? Readiness mentions "Assign seat tiers to members".**

Being active isn't sufficient. A member also needs a seat tier, and a member without one cannot use Claude. The **Assign seat tiers to members** check is unfinished when an active member of the organization has no tier.

As the organization owner you clear it on the **Users** page, provided a seat is free. To find the affected person, look for **Unassigned**, which is what a member without a seat shows on that page. If no seat is free, note that allocating seats belongs to your tenant administrator or the organization that manages your billing account.